Before a procurement officer approves a new add-on for her company's analysts, she wants to know whether appearing in the Claude marketplace means Anthropic guarantees how it works. The add-on in question is the Oxford Economics MCP connector, a plugin that gives Claude access to Oxford Economics' research, data and forecasts through two tools, EconomicAnalysis and EconomicData. Its listing answers her directly: "Only use plugins from developers you trust." The stated reason is that Anthropic does not control which tools developers make available, and it cannot verify that those tools will work as intended or that they won't change. Her approval therefore turns on whether her company trusts the plugin's developer, and she notes in her review that the listed tools could change later.